**Q: Is Claude Sonnet 5.5 cheaper than Claude Opus 5.5 across the board, or is there a catch on the caching line items?**

At list prices there is no exception: Claude Sonnet 5.5 is half of Claude Opus 5.5 on each line. In USD per million tokens:

| Line | Claude Sonnet 5.5 | Claude Opus 5.5 |
| --- | --- | --- |
| Input | $2 | $4 |
| 5-minute cache write | $2.50 | $5 |
| 1-hour cache write | $4 | $8 |
| Cache read | $0.10 | $0.20 |
| Output | $10 | $20 |

Two cautions apply. Cache-read prices differ by model, so do not reuse either figure elsewhere; Claude Sonnet 5, for example, was priced at $0.20. And when choosing between models, compare cost per completed task rather than per token.